Phase completion is the term that Anthropic's archived riv2025-long-horizon-coding-agent-demo uses for how its coding agent is incentivized. Each phase of a build has a clear deliverable, and producing it unlocks the next phase, as laid out in `prompts/system_prompt.txt`. A related term is `deploy-state`, an AWS SSM parameter. It serves as the bridge between the CDK deployment, which runs in CI/CD, and the agent's awareness of what has been deployed.